When your code refuses an agent's tool call, two audiences can be told why: the model that made the call and the person using the app. The Claude Agent SDK gives each one a separate field in the output of a `PreToolUse` hook, the callback that runs before a tool call. Text for the model goes in `permissionDecisionReason`, text for the user goes in `systemMessage`, and the block itself comes from `permissionDecision: 'deny'`. In TypeScript, with the hook input cast as `preInput`:

```typescript
const preInput = input as PreToolUseHookInput;
return {
  systemMessage: "Remember: system directories like /etc are protected.",
  hookSpecificOutput: {
    hookEventName: preInput.hook_event_name,
    permissionDecision: "deny",
    permissionDecisionReason: "Writing to /etc is not allowed"
  }
};
```